**Someone told me that a bigger Claude model with its effort turned down can be more efficient than a smaller model. Is that true?**

Sometimes, yes. Anthropic says that effort level affects the balance of quality, speed and cost for Claude models. In its July 24, 2026 article on choosing a model, it stated that higher-class models at lower effort can sometimes be more efficient than smaller models. At the other end, higher-class models at higher effort offer the best possible performance.

Anthropic also notes that models are priced differently per token, and that their price per task differs with their capabilities and effort level.